An investment analyst comparing app-building startups distrusts any success percentage that arrives without a definition. He wants to know how often an automated builder finishes the job, and how that was counted.

For Anything, the startup whose Claude-powered agent builds software for non-technical users, Anthropic's case study reported that the agent maintained a 91-96% success rate. The figure applies to complex product builds, ranging from databases to App Store deployment.

Three signals went into the measurement: generation completion rates, agent self-reports, and in-product user feedback. In his notes the analyst should record the number as a range, 91-96%, attribute it to Anthropic's case study on Anything, and list those three measures beside it, since one of them is the agent's own report on its work.